# MCP tool search in Claude Desktop on 3P

Claude Desktop on 3P is the third-party deployment of the app. Its Claude and Code tabs run sessions on Claude Code, which sends their requests to the organization's LLM gateway or provider. MCP tool search governs how those sessions handle MCP tools. Rather than inlining every tool schema into the context window, a session loads each schema on demand.

The feature places a requirement on the gateway. While tool search is on, requests carry experimental headers and fields, and the gateway or provider has to accept them. Three additions make up the tool-search request shape:

1. The value `tool-search-tool-2025-10-19` in the `anthropic-beta` header
2. Deferred tool loading
3. `tool_reference` content blocks

On most gateway deployments, the app version determines the default, and the `toolSearchEnabled` key overrides it:

| Claude Desktop version | Default | Override |
|---|---|---|
| 18.57950.1 or later | On | Set `toolSearchEnabled` to `false` to turn it off |
| Earlier than 18.57950.1 | Off | Set `toolSearchEnabled` to `true` to turn it on |

An organization that never set the key will therefore see the tool-search shape arrive at its gateway once devices move to 18.57950.1 or later. The table covers most gateway deployments, not all deployments: some, such as Microsoft Foundry, keep tool search off by default.

Having tool search on doesn't mean that every Claude Code beta reaches the gateway. On most gateway deployments, Claude Desktop turns off Claude Code's other experimental beta features. Two things are exempt from that: the provider's Auto mode review, and the per-turn control and thinking values in the `anthropic-beta` header.